Naming `claude-opus-4-8` as the backup for Claude Fable 5.2 takes three changes to a Python request on the Claude API. The call moves to the SDK's beta namespace, gains the beta flag, and lists the backup as an object with a `model` key.

```python
response = client.beta.messages.create(
    betas=["server-side-fallback-2026-07-01"],
    model="claude-fable-5-2",
    fallbacks=[{"model": "claude-opus-4-8"}],
    max_tokens=16000,
    messages=[{"role": "user", "content": "Explain this lab protocol."}],
)
```

Together these enable server-side refusal fallbacks, which repeat a policy-declined request on the backup within one call. A mistyped `server-side-fallback-*` flag produces a 400. The feature is rejected in batches, absent on Amazon Bedrock, Vertex AI and Microsoft Foundry, and unlisted for Claude Platform on AWS.